**Team template: reporting a failed or odd Claude call from the OpenAI SDK**

Fill in this form when a test request sent through the Claude API's OpenAI SDK compatibility layer misbehaves. That layer accepts requests from an official OpenAI SDK pointed at `https://api.anthropic.com/v1/` and is intended primarily for evaluating models.

**Request ID.** Copy the value of the `x-request-id` response header. It holds the Claude API request ID. In this layer it stands in for the `request-id` header, so search saved headers for the name with the `x-` prefix.

**Response identifiers, if a completion came back.** Record `id`, `object`, `created` and `model` from the response body. All four are fully supported, and `model` matters most when several Claude models are being compared in one run.

**Error text, if the call failed.** Paste the message in full. The error arrives in a format consistent with the OpenAI API, yet its detailed wording is not equivalent to what OpenAI would send. It is useful in a log or a debugging session, and those are its only proper uses, so do not propose a fix that matches on the text.

**Do not report these as bugs:**

- A missing `openai-processing-ms` header. The layer does not return it, so it cannot be used as evidence of slowness.
- A missing `openai-version` header, which is likewise never sent.
- A blank `system_fingerprint`, `service_tier` or `logprobs` field. Each of these is always empty.